# Listing the versions of a Managed Agents agent

In the Managed Agents beta of the Claude API, an agent is an object with an ID and a version number. The List Agent Versions endpoint returns the versions that belong to a single agent:

**GET** `/v1/agents/{agent_id}/versions`

Its only path parameter is `agent_id`, a string that identifies the agent whose versions you want. One request therefore covers one agent.

A request to the Claude API with curl looks like this, with the agent's ID in `AGENT_ID` and the API key in `ANTHROPIC_API_KEY`:

```bash
curl https://api.anthropic.com/v1/agents/$AGENT_ID/versions \
    -H 'anthropic-version: 2026-10-21' \
    -H 'anthropic-beta: managed-agents-2026-04-01' \
    -H "Authorization: Bearer $ANTHROPIC_API_KEY"
```

The response is an object with two members. The first, `data`, is an array of `BetaManagedAgentsAgent` objects, and these objects are the agent's versions. The second, `next_page`, is an optional string or null.

An item in `data` is more than a version number. In Anthropic's example response the item is a complete agent object marked `"type": "agent"`, and it carries an integer `version` such as 1. Its other fields can be read in three groups:

- **Identification:** `id`, `name`, `description` and `metadata`.
- **Configuration:** `model`, `system`, `tools`, `skills`, `mcp_servers`, `multiagent` and `execution_identity`.
- **Time fields:** `created_at`, `updated_at` and `archived_at`.

The example agent is named "My First Agent" and has the ID `agent_011CZkYpogX7uDKUyvBTophP`. Its `created_at` and `updated_at` are both `"2026-03-15T10:00:00Z"`, while `archived_at` and `multiagent` are null.